**How to apply the Zoom plugin's Phone API Service Pattern during a migration**

"Phone API Service Pattern (Migration-Safe)" is an example in the phone skill of the Zoom plugin, which sits under the partner-built folder of Anthropic's knowledge-work-plugins GitHub repository. The steps below follow its stated goals and its operational notes.

1. **Keep OAuth token usage in server code.** Isolating the token there is the first of the pattern's three goals. The service functions receive it as an `accessToken` argument.

2. **Support the current call history/call element model.** This is the second goal. For call elements, the example supplies a function that fetches `https://api.zoom.us/v2/phone/call_element/${callElementId}` and hands back the parsed JSON:

```javascript
export async function getCallElement(accessToken, callElementId) {
  const res = await fetch(`https://api.zoom.us/v2/phone/call_element/${callElementId}`, {
    headers: { Authorization: `Bearer ${accessToken}` },
  });
  if (!res.ok) throw new Error(`call_element failed: ${res.status}`);
  return res.json();
}
```

3. **Stay compatible with old payload fields while migrating.** The third goal is met with fallback fields, which are field names that the code accepts in place of the preferred ones for as long as the migration is under way.

4. **Log each use of a fallback.** The operational notes name `call_logs` and `call_path` as the fallback fields and recommend explicit logging whenever either of them is encountered. The example's service code contains no such logging, so it has to be added.

5. **Delete the fallback path at the end.** According to the same notes, the fallback path should be removed once the migration is complete.